**Are the plugin's scripts and config really there?**

An author debugging a Claude Code plugin command may want to know whether the plugin's scripts and configuration are in place and whether the plugin root variable resolves. Three bash-execution lines, each an exclamation mark plus a backticked command, answer those questions:

```bash
!`ls -la ${CLAUDE_PLUGIN_ROOT}/scripts/`
!`ls -la ${CLAUDE_PLUGIN_ROOT}/config/`
!`echo "Plugin root: ${CLAUDE_PLUGIN_ROOT}"`
```

The two `ls -la` lines check resource availability, and the `echo` line shows the expansion of `${CLAUDE_PLUGIN_ROOT}`. These suggestions appear among the development tips of the command-development skill in the plugin-dev plugin.